A report generator for a property management firm downloads a spreadsheet through the Claude API, using code that runs in a Claude Managed Agents cloud sandbox with `limited` networking. Managed Agents is in beta under the header `managed-agents-2026-04-01`. The download returns 404. The developer is sure the file exists and spends an hour rechecking its identifier.

File upload and download requests from a `limited` sandbox can return a 404 whose message does not name the cause, which is why the failure looks like a missing file. The thing to check is the API key that the sandbox code uses: find out which organization owns it. If another organization owns the key, move the upload or download call out of the sandbox.